**Runbook: handing a UI-testing agent on Claude Haiku 4.5 from one session to the next**

*Purpose.* Our agent tests a web application on the Claude API by calling tools and examining screenshots. A full pass needs more context than one session holds, so the work spans several sessions.

**1. Know the ceiling.** A request to Claude Haiku 4.5 has a 200k-token context window, and the token budget given to the model through context awareness is the same 200k. Context awareness lets the model track its remaining window. Claude Sonnet 4.5 is the only other model that has it, with an identical budget, and it is retired on Anthropic-operated platforms.

**2. Count screenshots as consumption.** Image tokens are part of the budget, so each screenshot lowers the space left for test steps.

**3. Leave usage reporting to the API.** After each tool call, the API tells Claude Haiku 4.5 where it stands with a tag of this form:

```xml
<system_warning>Token usage: 35000/200000; 165000 remaining</system_warning>
```

The first number is the tokens used, the second the total, and the last the capacity still available. Never add this tag to a request yourself.

**4. Write state artifacts for a quick restart.** State artifacts are the records one session leaves for the next. Ours list the screens already tested, the defects found and the next screen to open. The design goal is fast context recovery when a new session begins.

**5. Follow an established approach.** Model the handoff on the memory tool's multisession pattern, which gives a concrete method for agents that run across multiple sessions.